The backend engineer on a hotel concierge app has been asked to build a relay for the iOS team's Claude traffic, and he wonders whether he must translate some Apple-specific format. He doesn't. When a Swift app uses the `.proxied` auth mode of Claude for Foundation Models (the beta package that connects Claude to Apple's Foundation Models framework on the OS 27 betas), the proxy receives standard Messages API requests.

His relay has two jobs. First, it attaches a credential in the header `Authorization: Bearer <credential>`, where the credential is either a Workload Identity Federation access token or a Developer API key. Second, it forwards the request to `https://api.anthropic.com`. Because the credential is added on the server, the concierge app itself ships without a key. Any `headers` that the app passes to `.proxied(headers:)` arrive on each request, and he can check them to authorize the caller.